**Q: New to this. Our GitHub repo already has skills in a .claude/skills folder. Will an agent in Claude Managed Agents notice them if I mount the repo?**

It will, provided the folder is at the root of the repository. According to the July 2026 Claude Cookbook recipe "Skills: pick up a repo's .claude/skills automatically," when a GitHub repository is mounted in a Claude Managed Agents session, its root `.claude/skills` directory is discovered at session start and injected into the agent. The skill's description drives what happens next. When a request matches that description, the agent uses a read-then-follow protocol: it reads the skill first and then follows it. The recipe also teaches the layout and lifecycle rules for these skills, so check them when arranging your folder.